# Worked example: a Claude Code plugin with an MCP server and a hook on its tool

The plugin `my-plugin` will give Claude a database tool and run a script after each use of it.

**Declare the server.** An MCP server exposes tools from an outside system to Claude. The plugin defines it in `.mcp.json` at its root, in the format of a project `.mcp.json`. This version skips the optional `mcpServers` wrapper, so the server name is a top-level key:

```json
{
  "db": {
    "command": "node",
    "args": ["${CLAUDE_PLUGIN_ROOT}/server.js"]
  }
}
```

**Validate it.** From the plugin directory, run `claude plugin validate .`. In Claude Code v2.1.281 or later, the command inspects `.mcp.json` and raises an error for any server entry that would be dropped during loading.

**Confirm it loaded.** Load the plugin and enter `/mcp`. The list should include `plugin:my-plugin:db`.

**Attach the hook.** Suppose the server offers a tool called `query`. Plugin tools are named `mcp__plugin_<plugin>_<server>__<tool>`, and the hook's matcher needs that whole string, because the server name alone never matches. Save this in `hooks/hooks.json`:

```json
{
  "hooks": {
    "PostToolUse": [
      {
        "matcher": "mcp__plugin_my-plugin_db__query",
        "hooks": [
          {
            "type": "command",
            "command": "\"${CLAUDE_PLUGIN_ROOT}/scripts/after-query.sh\""
          }
        ]
      }
    ]
  }
}
```

**Write the script.** Save `scripts/after-query.sh` and make it executable. The hook process gets `CLAUDE_PLUGIN_ROOT` and `CLAUDE_PLUGIN_DATA` as environment variables. It also gets one `CLAUDE_PLUGIN_OPTION_<KEY>` variable per user configuration value, meaning the `userConfig` values that Claude Code prompts the user for. The script can read all of them directly.